**Q: Is there a small set of smoke tests for a Zoom Video SDK integration on Mac? I'd like something I can try in a few minutes.**

Three "quick probes" appear in the Video SDK macOS 5-Minute Preflight Runbook, a checklist in the partner-built Zoom plugin for Claude that is meant for use before deep debugging:

- Token issuance and the join flow succeed once, end-to-end.
- Audio and video publish-subscribe operations complete with the expected callbacks.
- Leaving and rejoining works without leaked listener or stream state.

Together they cover getting into a session, exchanging media, and leaving and coming back. The runbook follows the probes with a decision tree that links symptoms such as an immediate join failure or stuck media state to likely causes.